Planning a year of on-call work for a ferry operator, a developer marks the connection between Claude and the timetable server as "set and forget." The setup went smoothly, and nothing has needed touching since.

That label doesn't fit a Claude Enterprise MCP tunnel, where renewal is your organization's duty. Three items have to be replaced in time:

- the connect token, which authenticates the tunnel client's outbound connection
- the server certificate, which your proxy presents to Anthropic
- the certificate authority (CA), against which Anthropic verifies that certificate

Anthropic checks the server certificate only against CA certificates that aren't revoked or expired, so an expired CA no longer vouches for the proxy. The ferry operator's developer should track the expiry date of each of the three items, put them in the on-call plan, and schedule each replacement ahead of its date.